**Q: I've designed plenty of REST APIs but haven't modeled one for Claude. What's a reasonable top-level Python class for a response body it should generate?**

A four-field Pydantic model works with structured outputs, the Claude Platform feature that makes the response follow a JSON schema you supply. `status` is a string, `data` holds the payload, `errors` is an optional list, and `metadata` carries the request ID:

```python
from pydantic import BaseModel

class Payload(BaseModel):
    message: str

class APIError(BaseModel):
    code: str
    detail: str

class Metadata(BaseModel):
    request_id: str

class APIResponse(BaseModel):
    status: str
    data: Payload
    errors: list[APIError] | None = None
    metadata: Metadata
```

With the Anthropic Python SDK, pass `output_format=APIResponse` to `client.messages.parse` on a supported model such as `claude-opus-5-6`, then read the result from `response.parsed_output`.